**How the Workload Identity Federation token endpoint reports failure**

Workload Identity Federation (WIF) lets a workload trade a JWT from its identity provider for a short-lived Anthropic token. The trade happens at `POST /v1/oauth/token`, and failures come back in the standard Claude API error shape.

Two error families matter here. A `400 invalid_request_error` concerns the request itself: the `federation_rule_id` (an `fdrl_` ID) is malformed, a required field is absent, or `workspace_id` was sent with a value that is neither a well-formed `wrkspc_...` ID nor the literal `default`. The message in such a response names the problem. Because the request is turned away before the rule's organization is confirmed, it creates no entry in the authentication history.

A `401 authentication_error` is a denial of the assertion, meaning the JWT that was submitted. Whichever check failed, the message reads `Authentication failed`. Anthropic keeps it uniform because an error that differed by check would let a caller probe how a rule is configured. The actual reason is recorded on the attempt's entry in the authentication history of the Claude Console, at https://platform.claude.com/keys/workload-identity?tab=history. An entry might show `match_subject_prefix`, meaning that `sub` failed the rule's `subject_prefix`, or `workspace_id_required`, meaning that a multi-workspace rule received a request naming no workspace.

The Anthropic SDK reports an exchange failure as `WorkloadIdentityError`, with these language-specific types:

| Language | Type |
| --- | --- |
| Ruby | `Anthropic::Credentials::WorkloadIdentityError` |
| Go | `error` |
| Java | `UnexpectedStatusCodeException` |
| C# | `WorkloadIdentityException` |
| PHP | `OAuthException` |

Each one gives the HTTP status and the error details from the response body. Outside C# and PHP, the request ID is available too, on the error, in the exception's response headers, or in the error's message.